Rosalind owns the Claude Team plan for a forty-person architecture studio. New hires keep asking whether the AI workspace they opened is the company one or their personal account, because nothing on the opening screen says whose it is. She had been answering with a pinned chat message and a screenshot.

Company branding in Claude Cowork addresses this. Cowork, which lets members hand tasks to Claude, surfaces an organization's branding, and that includes a redesigned home screen tailored to the team. The setup is an owner's job: owners on Team and Enterprise plans configure branding within **Organization settings**. Since Rosalind holds the owner role on a Team plan, she opens **Organization settings** and configures the studio's branding there, so that Cowork shows it to her staff.